Hana maintains a Python web service where students at many schools ask a Claude Agent SDK tutor for homework help. She wants her observability backend to show which student and which school each agent run belonged to.

In the Python Agent SDK, she builds the options per request and places the IDs in `OTEL_RESOURCE_ATTRIBUTES`, next to her OpenTelemetry exporter configuration:

```python
from urllib.parse import quote

options = ClaudeAgentOptions(
    env={
        # ... exporter configuration ...
        "OTEL_RESOURCE_ATTRIBUTES": f"enduser.id={quote(request.user_id)},tenant.id={quote(request.tenant_id)}",
    },
)
```

Here `request` is the incoming request object from her web framework, carrying the user and tenant IDs. The `quote` calls percent-encode each value, which is needed because the variable reserves commas, spaces, and equals signs. With these options on the `query()` call, the requesting user and tenant are attached to every span and event from that one request. In Python, `env` is merged on top of the inherited environment.